**I keep seeing "Semgrep Guardian" in the Claude marketplace. Is it a general code-style linter, or does it do something else?**

It is listed as a security tool. Semgrep Guardian is a plugin in the Claude marketplace on claude.com, and its listing describes it this way: "Scans agent-generated code for security vulnerabilities." The target named there is code written by an AI agent, and the things it looks for are vulnerabilities, so the description concerns security flaws and says nothing about formatting or style. The Semgrep Guardian listing is also marked "Anthropic verified." You can find it at claude.com/marketplace/plugins/semgrep-guardian.